**Installing tools once**

Greta's nightly checks need a linter and several packages. Her workaround is to open the job's instructions with a paragraph of install commands.

That setup belongs in the cloud environment of her Claude Code cloud scheduled task (research preview). She picks one under **Cloud environment**, below **Trigger** in the creation dialog, or under **Advanced settings > General** if it isn't there. An environment that is already selected can be kept or swapped. It controls three things:

- **Network access:** the level of internet access during each run.
- **Environment variables:** values Claude can use during each run. They are visible to anyone who uses the environment.
- **Setup script:** installs the dependencies and tools the task needs.

The setup script's result is cached, so the script doesn't re-run on every session. Greta moves her install commands there.